**Q: I have auto mode on in a claude.ai cloud session, yet I got asked for permission before Claude read a colleague's artifact. Shouldn't auto mode have handled that?**

Auto mode does not skip this particular prompt. The Claude Code 2.1.257 release of September 1, 2026 changed Cowork sessions and claude.ai cloud sessions so that reading an artifact that isn't yours always asks you first. Auto mode was named explicitly as no exception.

Your colleague's artifact belongs to someone else, so the request you saw is the intended behavior. Expect the same question in Cowork whenever the artifact to be read is not your own.